# Spending limits that stop PR Steward

PR Steward, the Claude Code feature that watches GitHub pull requests, can run into four kinds of spending limit, and each one produces its own comment.

**Organization usage.** `PR Steward hasn't started: your organization has no extra usage available` calls for an Owner of the Claude organization, who adds usage credits or raises the spend limit in **Organization settings > Usage** (claude.ai/admin-settings/usage). If you had asked PR Steward to start, ask again. Otherwise, the next push starts it. On a bot's pull request, comment `@claude steward` instead.

**The repository's monthly spend limit.** Either an Owner raises this limit or you wait for the first of the month (UTC). The step after that depends on the comment:

- After `PR Steward hasn't started: this repository has reached its monthly spend limit`, comment `@claude steward`.
- After `PR Steward is paused on this pull request: this repository has reached its monthly spend limit`, push to the pull request or comment on it.
- After `Claude PR Steward: I've stopped watching this pull request because this repository has reached its monthly spend limit`, which appears when PR Steward runs in a self-hosted environment, start it again as the comment says.

**The session's spend cap.** A comment saying `this session's spend reached the repository's PR Steward budget` means that one session hit the cap set for the repository. You can finish the work yourself or add the `claude-pr-steward-watching` label again, which starts a new session.

**The limit for a bot's pull request.** On a pull request that another service's bot opened, PR Steward can post `Claude PR Steward: I've used up this repository's limit for a bot's pull request, so I've stopped.` Finish by hand, or comment `@claude steward` to start again with the full limit.